Overly broad access in Claude Platform's Workload Identity Federation can come from a rule expression that returns `true` for JWTs it was never meant to admit. For that reason, a constraint that fits a static matcher, such as an exact `sub` value in `subject_prefix` or an exact top-level string in `claims`, is better written there. A Common Expression Language (CEL) expression in the `condition` matcher should be treated as a security boundary.